**Side by side: one brand-new event, two axt-verify commands**

An Access Transparency event has just appeared on an organization's Activity Feed in the Compliance API. Its index in the transparency log (beta, on Claude Platform) is higher than anything the latest published checkpoint covers, where a checkpoint is the log's signed commitment to its entries so far. Anthropic's verifier `axt-verify` calls this outcome Pending, one of four alongside Verified, Not logged and Failed. It is normal for a short time after an event appears. What follows depends on the command.

| | `axt-verify run` | `axt-verify events FILE` |
| --- | --- | --- |
| Where the event comes from | The Activity Feed | A file you hold, such as an export or an auditor's sample |
| State file | Saved for the next run | Not touched |
| Immediate handling | Records the event | Waits up to a minute for a covering checkpoint |
| Exit status if nothing else is wrong | `0` | `3` when no covering checkpoint arrives |
| How it settles | A later run verifies it once a checkpoint covers it | You run the command again later |
| When it becomes a failure | Still pending after 24 hours | Not yet covered on two runs at least a day apart |

The difference comes from memory. A scheduled `run` has successors that can finish the job, whereas `events FILE` has no later run to settle the event. You therefore track the day-apart rule yourself, and a repeat result is escalated the same way as exit status `1`, the verification failure status.

Once covered, the event counts as Verified if a leaf rebuilt from it is committed at its index in the signed log. The report also shows the origin, the checkpoint's tree size and root hash, and the append-only check's starting tree size. With `--json`, it arrives as one JSON object on each line.